**Word limits for the Clinical Trial Forecast copy edit?**

There is a relative target and a set of absolute caps. The copy-editing prompt in Anthropic's Clinical Trial Forecast skill tells Claude to return 60–90% of the input's length and never anything longer than the input. It also sets hard ceilings according to which part of the report is being edited:

| Part | Ceiling |
|---|---|
| Summary | at most 900 words |
| Narrative body ("How the forecast is built") | at most 3,500 words, including tables |
| Appendix | at most 2,500 words |
| Chapter | at most 3,000 |

An input that exceeds the ceiling for its part has to be cut to that ceiling.